Tom collects credit card sign-up bonuses and has accounts at seventeen banks. After connecting sixteen of them to Claude, he can't add the last one.

He has reached the cap in Personal Finance, the beta feature that links financial accounts to Claude on Pro, Max, and Ultra plans in the US. It supports up to 16 linked banks. At the limit, he has to unlink one bank before he can link another.

Once there is room, the control depends on his device. On the web and Claude Desktop, he clicks "Link another account" at the top of the Personal Finance page. In Claude for iOS and Claude for Android, he taps the gear icon in the top right of the page, then taps "Link another account."